**One of my URLs is already showing up in Claude's answers. How do I get it blocked, and will they just take my word that it's mine?**

You submit a request to Anthropic by email, and it has to include information proving that you own the URL. Any of these can serve as proof:

- an ICANN registration
- a WHOIS lookup result
- a domain registration payment receipt
- an SSL certificate
- use of a domain-specific email address

This request blocks access to a URL that already appears in Claude outputs, and it applies to all content types.